**Launch-day timeline for a new EFS workspace**

A team that builds internal coding tools has just created a Claude Platform workspace with Enterprise Frontier Safeguards (EFS), which is in beta. No other workspace sends data to its bucket. The times below are illustrative.

**09:00, before any request.** The admin confirms that the Compliance API is on. This check comes first because a request made while it is off produces no Transcript, and nobody on the team could go back and review it. The API has to stay on afterward as well.

**09:05, test traffic only.** An engineer sends requests that contain nothing sensitive. The bucket selection may not be in effect yet, and in that window Sealed Safety Data (prompts, responses, and model reasoning in encrypted form) might be written to Anthropic-managed storage. Being new doesn't exempt the workspace, and a Legacy Zero Data Retention (ZDR) arrangement wouldn't either. The exception covers an existing workspace on **Legacy ZDR** that is getting its first bucket, where Anthropic retains no more than Legacy ZDR allowed until the selection takes effect.

**09:40, first object.** A new object appears in the bucket. The engineer was watching both `slab/` and `safeguards-data/slab/`. A 10-minute wait starts from this arrival.

**09:50, real traffic.** The wait is over, so normal requests can begin.

**10:30, readable data.** The admin notices that **Safety Case and Transcript storage** still reads **Not copied to your storage**. In that state, Safety Cases arrive only for organizations with access to the Safety Cases API. The setting is optional and can be filled in after setup, so the admin selects the bucket to receive Transcripts and Safety Cases that the team can read.